The logs of a fact-checking browser extension show one outgoing call to the Claude API, yet the response records four separate web searches. Its developer suspects a retry bug somewhere in the extension.

There is no bug. The extension enabled `web_search`, a server-executed tool, meaning Anthropic runs it instead of the application. Such tools run their own loop inside Anthropic's infrastructure. Claude searches, reads the results, determines whether another search is needed, and repeats until it has what it needs, all before the response comes back and without the extension taking part. A single request can therefore trigger several web searches or code executions.

The `server_tool_use` blocks in the response show what ran and what came back. The extension builds no `tool_result` for them and usually just reads the final answer. The main exceptions are a paused loop (`pause_turn`) and a turn that also calls a client tool.